**`requires_action` before `budget_reached` with async tools**

`requires_action` can appear on an idle event ahead of `budget_reached` in a Claude Managed Agents (beta) session that has async tools and a budget, which is a hard spend cap. After you send the confirmation or tool result, the session can go `running` again without making any model request. It then goes idle with `budget_reached`, the stop reason for a session paused at its cap.